**A tester started connecting our connector in two tabs and the flows got crossed. We keep one pending Claude request per session. What should we change?**

Key each request separately. In the beta flow for signing up with Claude from a connector, your authorization server first validates the authorization request that Claude sends, the same way it validates any other one. It then generates a new random value and saves two things under that value in the browser session: the request and the current time.

Your pages carry the random value along, so each tab points to its own saved request and two open tabs don't mix. The saved time matters at the end, because you complete Claude's request only if you saved it less than 30 minutes earlier.